**I copied our org ID from the Console into the EFS key instructions, `org_` and all. A colleague says that's wrong. Is it?**

Your colleague is right. In `customer-key-setup.md`, the file you send to a customer who is creating their own key for Enterprise Frontier Safeguards (EFS) on Claude Platform, `<ORGANIZATION_UUID>` takes the bare UUID. Find it on the organization settings page of the Claude Console (https://platform.claude.com/settings/organization) and drop the `org_` prefix.

While you're fixing it, check which organization you copied from. The value must be the ID of the organization that carries your customers' traffic. Your internal organization's ID is the wrong one. Replace the placeholder everywhere it occurs in the file, including the AWS KMS key policy.